**`next.to` in Claude Code mods**

`next.to` lets a Claude Code mod's hook skip the hooks of other mods. Calling it requires the mod to run in the `prepend` or `append` tier. Who can place a mod in those tiers depends on the scope of `prependPlugins` or `appendPlugins`. For the tiers that each of the two can skip to, search the mods type declarations for `type Next<` and read its `to` entry.